**Is a member's personal plugin only downloadable by keys from their own organization? We run several linked Claude Enterprise orgs.**

Not only those. A key bound to the parent organization that carries `read:org_audit` or `read:compliance_org_data` can download the files of plugins in members' personal marketplaces in any organization under that parent, provided that organization has access to the Plugins API. The caller names the target with the `organization_id` query parameter:

```
GET /v1/organizations/plugins/{plugin_id}/versions/{version}/content?organization_id={organization_id}
```

The `read:compliance_org_data` scope allows this read while the Compliance API is on. The Compliance API Activity Feed can record these downloads, though it is not guaranteed to. Keys with `read:plugins` stay within the organization they were created in.